# How to hold a conversation with a message thread in Python

Message threads are a beta feature of the Anthropic Python SDK. The server keeps the conversation, and each request carries only the new messages, not the full history.

**1. Create the thread.** `client.beta.messages.thread(...)` accepts what `create()` accepts. No request goes out until the first turn.

```python
thread = client.beta.messages.thread(
    model="claude-sonnet-5-6",
    max_tokens=1024,
    system="You are a support agent for Acme.",
)
```

**2. Send each turn.**

```python
first = thread.send({"role": "user", "content": "My order #4821 hasn't arrived."})
second = thread.send({"role": "user", "content": "It's been two weeks."})
```

To run the tool loop over the same conversation, call `thread.tool_runner()`.

**3. Give every user a separate thread and separate objects.** The thread does not copy what you pass it. A later edit to one of those objects can reach later requests, automatic resumes included.

**4. Retry according to what the thread kept.** When `send()` or `stream()` fails, compare the length of `thread.messages` with its length before the call. A longer list means that the thread kept your message, and sending it again would repeat it, so call `send()` with no messages. Otherwise make the same call again.

```python
message = {"role": "user", "content": "Is there an update?"}
before = len(thread.messages)
try:
    reply = thread.send(message)
except Exception:
    if len(thread.messages) > before:
        reply = thread.send()
    else:
        reply = thread.send(message)
```

Because a retry can resend the whole history, pass strings and lists. Avoid open files, generators and paths that change.